**Q: How does Claude Code decide whether to just run a tool, refuse, or stop and ask me? And can our admins have a say in that for the whole team?**

Claude Code's permissions system makes that decision. It is one of the built-in security features, and it works through permission rules. For a given tool call, the rules decide among three outcomes: the call runs, the call is blocked, or Claude Code asks for approval first. Administrators can also set rules in managed settings, so your admins do have a way in. One caution applies to shell commands: a Bash rule misses some command forms. Before relying on one, check what a Bash rule doesn't match and how rules combine with permission modes.